The `organization` namespace holds the Admin API endpoints, which manage a Claude Platform organization, in Anthropic's SDK and CLI. Its spelling is `client.organization` in general, `client.Organization` in C# and Go, `client.organization()` in Java and Rust, and `$client->organization` in PHP. The CLI form is `ant organization`. This Python example calls the organization info endpoint:

```python
client = anthropic.Anthropic()

organization = client.organization.retrieve()

print(f"id: {organization.id}")
print(f"name: {organization.name}")
```